A university's course-registration system is written in Java. Its developer wants Claude to check seat counts through existing methods, but the examples she has come across for automatic tool execution were in Python and TypeScript. She has started planning a small sidecar service in one of those languages.

The sidecar isn't necessary. The tool runner, a beta feature that executes tools when Claude calls them and manages the request/response cycle and conversation state, is available in Anthropic's Java SDK. It is offered in the Go, PHP, and Ruby SDKs as well, alongside Python, TypeScript, and C#, for seven languages in total. She can define the seat-count tools with the Java SDK's helpers and run them with the tool runner inside the registration system.